Someone who wants to help moderate the Model Context Protocol (MCP) community must already hold Member status and needs a Core Maintainer or Lead Maintainer as sponsor. The nomination links to examples of good judgment and composure in community interactions and confirms that the nominee understands the MCP Code of Conduct and community guidelines. The sponsor attests that the nominee can deal with sensitive situations discreetly and fairly. These conditions form the Community Moderator Nomination Checklist in SEP-2148, the MCP Contributor Ladder, created on 2026-01-15.